# Self-test: writing correct calls with the Anthropic PHP SDK

**Exercise 1.** A developer wants to set an optional argument on an SDK method and plans to pass it by position. Is that allowed?

*Answer.* No. The Anthropic PHP SDK specifies optional arguments through PHP named parameters, written `name: value`. Whenever a parameter has a default value, the caller has to set it by name. A typical Claude API call reads like this:

```php
$message = $client->messages->create(
    maxTokens: 1024,
    messages: [['role' => 'user', 'content' => 'Hello, Claude']],
    model: \Anthropic\Messages\Model::CLAUDE_OPUS_5_6,
);
```

**Exercise 2.** Two teammates initialize the same value object, an SDK class holding structured data. One writes `(new Base64ImageSource())->withData('U3RhaW5sZXNzIHJvY2tz')`. The other writes `Base64ImageSource::with(data: 'U3RhaW5sZXNzIHJvY2tz', ...)`, with the dots standing for further arguments. Which one uses a supported style?

*Answer.* Both do. The first uses a builder, which the SDK provides as an alternative. The second uses the static `with` constructor and named parameters, which is the recommended form.

**Exercise 3.** A script authenticates with a service account API key scoped to the organization. What must its requests include?

*Answer.* They need the workspace ID, placed in the `anthropic-workspace-id` request header. A personal key scoped to the organization has the same requirement.

**Exercise 4.** Name an authentication option for the SDK other than a personal or service account key.

*Answer.* Workload Identity Federation.